It is Wei's last week at her company. Over the months she sent coworkers links to several Claude Code sessions. She has archived the old ones and shut her terminal, and she expects the rest to expire when her account leaves the organization.

None of those actions ends the sharing. A link to a shared Claude Code cloud or Remote Control session keeps working after the sharer:

* archives the session
* turns off Remote Control or closes the terminal
* leaves or is removed from the organization, for a link shared as **Team** (the option on Enterprise and Team plans)

To stop sharing, Wei sets each session's visibility back to **Private**. She should do this before she moves on from a session or from the organization, so it belongs on this week's list, archived sessions included.